**Getting help drafting and testing a skill for Claude**

Writing a skill, the `SKILL.md` file that teaches Claude a workflow, does not have to be done alone. Anthropic offers a helper that works on the draft with you and tries the result on test prompts. You can use this helper in claude.ai as well as in Claude Code. It is itself a skill, and its name is `skill-creator`.